**Q: I assumed I'd have to log in to Google every time I launch the Accounting Email Listener from claude-agent-sdk-demos. Is that right, and how do I start it?**

No, the login is saved after the first run. Start the email-agent demo's Python listener like this:

```bash
source venv/bin/activate
python accounting_email_listener.py
```

The first time, a browser window opens for Gmail authentication and asks you to grant the necessary permissions. The script then stores the authentication token in `token.pickle` and keeps it for future use. Treat `token.pickle` as sensitive data and never commit it to version control.